**Worked example: turning a complaint about contracts into a hypothesis**

Anthropic's Founder's Playbook, a guide to building an AI-native startup, uses contract review to show how a founder in the Idea stage (the research phase before building) makes a problem testable.

*Starting point.* The founder writes, "Contract review takes too long." The playbook says this is not meaningfully testable.

*Sharpening.* Working with Claude, the founder answers four questions: who exactly has the problem, how often, how severely, and what they currently do about it. In the guide's view, a problem statement that can't answer these precisely isn't ready to validate. Its testable version reads: "In-house legal teams at mid-market companies spend 3+ days per contract review cycle because redlines are managed across email threads rather than a single version-controlled document." This is an illustrative hypothesis, not a measured finding.

*Attacking it.* Next, the founder asks Claude to argue against the idea and find disconfirming evidence, meaning evidence that refutes the hypothesis. The playbook says this can surface negative market signals, failed competitors, customer behavior patterns, and structural obstacles. Doing it before customer discovery is meant to keep user interviews open-ended rather than a search for confirmation. The guide calls this structured devil's advocate role a core use case at every stage of the AI startup life cycle.

*Finding the people.* Finally, the founder builds a target profile of the job titles, company types, team structures, and seniority levels most likely to feel the problem acutely. The playbook rates a precise profile far above a long contact list. The founder then locates the communities, events, LinkedIn groups, and Slack workspaces where those people gather, and ranks outreach by how close each person is to the problem.